A person's skills in collaborating with AI respond to properties of the machine, so Claude Academy treats the skills and the properties as two sides of a single system. The machine properties are the subject of the course AI Capabilities and Limitations. The human side, the competencies, is described by the AI Fluency Framework, also called the 4Ds.